**Q: We're roofers using Roofr, and plenty of quotes sit there unanswered. Does Zapier for Home Services have anything for that?**

It does. The Zapier for Home Services plugin in the Claude marketplace includes a component named `estimate-follow-up`, which chases quotes and estimates that customers haven't approved. The plugin's listing names six tools where it does this through Zapier: Jobber, Housecall Pro, ServiceTitan, JobNimbus, DripJobs and Roofr. Roofr is therefore covered. For those unapproved quotes and estimates, the listing says the component drafts follow-up messages, which can be texts or emails.